A flowchart that lays out a process, an interactive chart drawn from an uploaded CSV file, a side-by-side comparison for someone choosing between two options, and a diagram that accompanies an explanation of a system or concept are all things Claude might build within a reply. The output follows the question: a CSV sent with "What does the data show?" can lead to the chart, for instance. All four are examples of custom visuals, in beta for Claude chat and Cowork on web and desktop.